The Sid `NobodyHardDeletesSlabVersions` marks a deny that applies to every principal on an Enterprise Frontier Safeguards (EFS) customer-held Amazon S3 bucket:

```yaml
- Sid: NobodyHardDeletesSlabVersions
  Effect: Deny
  Principal: "*"
  Action: s3:DeleteObjectVersion
```

It covers `slab/` and `safeguards-data/slab/`. As long as it stands, no request permanently deletes a version there, although the lifecycle rules go on removing versions. Deleting the CloudFormation stack leaves the bucket policy in place, so the statement must be removed before the bucket can be emptied.